**Giving each employee their own skills and MCP servers in Claude in Office**

An administrator who wants different employees to receive different skills and MCP servers in the Claude Office add-in can host a `/bootstrap` endpoint. Such a server needs to check who is calling and decide what that person gets. Anthropic's minimal example does this in FastAPI: it validates the Entra ID token, consults a simple first-match role-based access control (RBAC) table, and answers with per-employee `skills` and `mcp_servers`. That example is the Python reference in the anthropics/financial-services repository, under `claude-for-msft-365-install/examples/python-bootstrap`.